Halfway through a Claude Code cloud session, Amara, a mobile developer, realizes that Claude needs to see the design team's private component library. Her GitHub account may view that repository but has no right to push to it. Her habit has been to paste files from the library into the conversation one by one.

Adding the repository to the session that is already running fits better. Claude Code 2.1.283 (September 25, 2026) improved this for cloud sessions: a private repository that the user's GitHub account can read but not push to attached for reading. Amara's read access on GitHub is therefore enough to bring the component library into the running session. The attachment in this case is for reading, which suits her aim of letting Claude consult the components.